**Q: Could someone show a working Python SDK call for a system instruction that applies to one turn only?**

Turn-scoped system messages are in beta, so call `client.beta.messages.create`, pass the beta name in `betas`, and put the system message after the user turn:

```python
client = anthropic.Anthropic()

response = client.beta.messages.create(
    model="claude-opus-5-6",
    max_tokens=4096,
    messages=[
        {
            "role": "user",
            "content": "Draft a short status update on the database migration for the team channel.",
        },
        {
            "role": "system",
            "clear_at": "next_user_message",
            "content": "The reader is on call: keep this reply under 50 words.",
        },
    ],
    betas=["mid-conversation-system-clear-at-2026-08-21"],
)
```

Here Claude Opus 5.6 receives the word limit on this request. Once a later user message is in `messages`, the instruction stops reaching the model.